**The failing turn is not always the turn that edited**

Turn 6 of a conversation, back on Claude Fable 5.1, fails with a 400, yet the harness changed nothing on that turn. The cause can be turn 5, where it routed to a model unable to read Fable 5.1 `thinking` blocks and also modified earlier content. Those blocks were left out unchecked then, but the modification persisted until Fable 5.1 could verify them again. The Claude API treats this as a normal prefix break, which is a 400 under `prefix_mismatch_behavior` `"error"` and a `prefix_binding_mismatch` drop under `"drop_block"`.